**How git and `gh` authenticate in a Claude Code cloud session without holding your token**

Inside the virtual machine (VM) of an Anthropic-hosted Claude Code cloud session, the git client holds a scoped credential rather than your GitHub token. That credential is checked and exchanged for the real token outside the VM. API calls get similar treatment: those made by the built-in GitHub tools, or by `gh` while it runs under the `proxy-injected` placeholder, have your real credentials put in as they go out. The component doing both exchanges is the GitHub proxy.